**Approval gates in the grow-pipeline skill**

The grow-pipeline skill belongs to Anthropic's small-business plugin, published in the GitHub repository anthropics/knowledge-work-plugins. It instructs Claude to read the market, build a ranked prospect list, write outreach in the business owner's voice and log every touch to the CRM (the customer relationship management system, such as HubSpot). Because the chain can send mail and change records, the skill sets approval gates, which are points where Claude waits for the owner's decision.

The governing principle is that one approval never covers the whole chain. In the skill's words, "The list, the copy, the send, and the CRM write are four separate decisions." An owner who accepts the prospect list has not yet accepted the messages, and an owner who likes the messages has not yet agreed to send them.

Several firm rules follow. Outreach stays in draft form until the owner explicitly approves a batch for sending. Nothing is written to the CRM without a yes, and Claude creates no deal unprompted.

Contacts whose details were inferred, as opposed to verified, get extra handling. Claude is told to flag them, to have them approved separately from the verified contacts, and never to send to inferred addresses in the same batch as verified ones. The skill's reason is that bounces at volume damage the owner's sending domain for months, and that damage reaches real customer mail.

Inference that is marked is allowed, but invention is not. No fabricated email address, phone number or competitor fact may enter the chain at any step.